# Code review: a stop command and a `post-session` hook on a bare host

This change targets a Claude Code self-hosted runner (public beta, Team and Enterprise plans) on a bare host whose init process adopts orphaned processes. The `post-session` hook is the lifecycle hook that the runner executes as the last step of a drain, its graceful shutdown.

```bash
# stop command in a wrapper script
kill -- -<pid>   # "stops the runner, its sessions and its hooks"
```

```bash
#!/bin/sh
# post-session hook
tar -cvf /var/snapshots/workspace.tar /workspace
```

**Comment 1: the note on the `kill` line is wrong.** A process-group-wide signal reaches the runner, and it reaches a subprocess in the middle of a `checkout` hook, which stays attached to the group on purpose. It misses the Claude session child and a running `post-session` hook, because each has a POSIX process group of its own. Shell job control and group-wide watchdogs have the same reach.

**Comment 2: `tar -v` writes to the runner's log pipe.** If the runner is force-exited on this host, the hook gets no signal and keeps going without supervision or a timeout. Its next write to the closed pipe can kill it with `SIGPIPE`. To survive that, send the output to a file:

```bash
tar -cvf /var/snapshots/workspace.tar /workspace > /var/snapshots/hook.log 2>&1
```

**Comment 3: know what the timeout does to `tar`.** When the hook runs past `--post-session-hook-timeout-sec` (60 seconds by default), the runner sends `SIGTERM` to the hook's entire process group and follows with `SIGKILL` two seconds later. A forked worker such as tar, rsync or git therefore ends along with the wrapper shell. One gap applies to the fix above: supervision stops when the hook's stdio closes, so a worker that redirected its output to a file and outlives the `SIGTERM` stage is out of the runner's reach.